# The Stop button and interrupted runs

**Stop**, clicked before quitting, keeps work from continuing at the next launch of Claude Desktop on third-party (3P). In version 19.39161.0 or later, a scheduled run that a quit or an update interrupted in the last 24 hours can continue when the app next starts, even when nobody is at the device. The same applies to tasks that a user starts in the Claude tab and to local Code sessions. The user clicks **Stop** inside the run, task, or session concerned.